**The agent's wait in brief**

The agent's wait is a pause between responses in Claude Managed Agents sessions with async tools (beta). It follows any response that only starts scripts and any response that uses no tool. It ends when a script gives output, a script ends, or a message arrives, and it can also end when a call becomes an MCP Task. Two cases skip it, and the agent continues immediately: a script fails to start, or the response that starts scripts is cut off.